`copyFullResponse` and `copyOnSelect` are Claude Code's two copy settings, and both live in the global config, `~/.claude.json`, rather than in a settings.json file. `copyFullResponse` makes the `/copy` command copy the full response without showing the picker. `copyOnSelect` is the key for turning off automatic copying of text you select with the mouse, which applies in fullscreen rendering and agent view.